A freelance web developer keeps a written list of every outside server that his tools talk to, mostly so he can troubleshoot when something stops working. A friend has recommended a way to set iPhone alarms by asking Claude, and before adding it he wants to know what address it reaches.

The tool is Superclock, a plugin in the Claude marketplace that sets real alarms on an iPhone from a conversation. Its listing shows what is included, and the first item is a connector, the piece that links Claude to an outside service. The connector has the same name as the plugin, Superclock, and it connects to `mcp.superclock.app`. That hostname is the entry he adds to his list.